**Q: Tried `region:` on the PHP Mantle client out of habit. What's the argument really called?**

It is `awsRegion`. In the Anthropic PHP SDK, the client for Amazon Bedrock's `bedrock-mantle` integration is `Anthropic\Bedrock\MantleClient`, and you give it the AWS region as a named argument to the constructor:

```php
use Anthropic\Bedrock\MantleClient;

$client = new MantleClient(awsRegion: $region);
```

Here `$region` holds the AWS region that your application uses. This form belongs to the `bedrock-mantle` client. The SDK's other Bedrock class, `Anthropic\Bedrock\Client` for `bedrock-runtime`, is built with the static constructors `::fromEnvironment()` or `::withCredentials()` instead.